`hook_failed` is the `CLAUDE_RUNNER_SPAWN_REASON` value that a Claude Code `spawn-runner` hook receives when the orchestrator reported the previous spawn request as failed and retryable. Typical causes are the hook exiting 1 or still running when `--hook-timeout` ended. The name can mislead, because the value is identical when the orchestrator returned the request to Anthropic without running the hook at all, for example while it was stopping. The variable needs Claude Code v2.1.318 or later on the orchestrator of a self-hosted environment, a public beta on Team and Enterprise plans.